The conflicts gate in the `deposition-prep` skill of Anthropic's claude-for-legal litigation-legal plugin is labeled "unbypassable." Before building a deposition outline, Claude is told to look for the matter slug, the matter's identifier, in this log:

`~/.claude/plugins/config/claude-for-legal/litigation-legal/matters/_log.yaml`

If the matter is missing, the instruction is to refuse and route the user to `/litigation-legal:matter-intake`. Intake is the step that runs the conflicts check and writes the log row that `deposition-prep` reads from.